Tomasz freelances for two clients. For one he develops on his own laptop, and the other runs its work in the cloud. He wonders whether a single Claude Code add-on for talking to Postgres databases can suit both arrangements.

The Prisma plugin for Claude Code is set up for both. It configures two MCP (Model Context Protocol) servers. The first is a local server, started with this command:

```
npx prisma mcp
```

The second is a remote hosted server at `mcp.prisma.io`. According to the plugin's marketplace listing, having both gives flexibility for local development and for cloud workflows. Since the plugin configures the local and the hosted server, Tomasz installs it and then works with Prisma Postgres databases through natural language prompts in Claude Code.